**Telling a key-endpoint outage from an invalid token**

When the authorization server's key endpoint (JWKS) is down, a Python Model Context Protocol (MCP) server cannot verify a token, yet the token may be perfectly valid. A `401` challenge is meant for tokens that fail verification. The verifier's `verify_token` method separates the two cases: failed verification returns `None` and produces the `401`, while an outage propagates as an exception. PyJWT signals the outage with `jwt.PyJWKClientConnectionError`, which the code catches ahead of `jwt.PyJWTError`.

```python
try:
    ...  # key lookup and jwt.decode
except jwt.PyJWKClientConnectionError:
    raise  # outage
except jwt.PyJWTError:
    return None  # 401 challenge
```